Tired of copying plugin names out of claude.ai by hand, a developer at a theater ticketing company wants a small script to list them. He can't work out what credential it needs or who hands it out.

The Plugins API lists the plugins in a Claude Enterprise organization, and it requires an Enterprise Admin API key. This is a scoped key, created by the organization's primary owner, so his next step is a request to that person naming the scope he needs.

`GET` endpoints accept the `read:plugins` scope. `POST` and `DELETE` endpoints accept `write:plugins`, and some endpoints also accept other scopes. His script makes one call, so `read:plugins` covers it:

```
GET /v1/organizations/plugins
```

The API is available to Claude Enterprise organizations only. Claude Platform (Claude Console) organizations and organizations with HIPAA readiness enabled cannot use it.